# Questions and answers: refunds when upgrading from Claude Pro, Max, or Ultra to Team

**Do I need to cancel my individual plan or ask for my money back?**
No, unless you subscribed through the Apple App Store. Upgrading to a Team plan cancels your Pro, Max, or Ultra subscription for you and triggers a prorated refund, meaning a refund for the part of the billing period you haven't used. Prepaid usage credits on your individual account are refunded too.

**How long does the refund take?**
It is issued about 24 hours after the Team payment goes through. Your bank may need several more business days to show it on your statement. Google Play purchases don't have this wait, but the refund can take a few days to appear.

**What changes if I subscribed through the Apple App Store?**
An in-place upgrade to Team isn't available for those subscriptions. The order is to cancel the iOS subscription in your Apple ID settings first and start the Team upgrade second. Any refund for the App Store subscription has to be requested from Apple directly.

**I claimed monthly API credits on Max or Ultra. Does that link continue on Team?**
It doesn't. The Max/Ultra link ends when you upgrade. After the Team plan has been active for seven days, the team's credits can be claimed by a Team Owner or Primary Owner.